The list call for Claude API user profiles never returns the status that shows whether Anthropic approved an end customer (a platform's own customer) for zero data retention (ZDR). A second cause of a missing status is a beta whose name starts with `user-profiles-`, because some of those betas omit it. Both causes are avoidable: fetch the user profile individually by its ID, and send no beta with that prefix. In the Python SDK, with `profile_id` holding the ID:

```python
client = anthropic.Anthropic()

profile = client.user_profiles.retrieve(profile_id)

print(profile.programs)
```